**Changing what Claude reads from a tool in Claude Code**

To substitute a tool's result after the tool has run but before Claude reads it, use a `PostToolUse` hook in Claude Code. The field to choose is `updatedToolOutput`, which handles built-in tools and MCP tools alike, whereas `updatedMCPToolOutput` is limited to MCP tools. If Claude gets the untouched result in a Cowork cloud session, look at which tool ran: there, neither field takes effect for certain tools, including `AskUserQuestion` and `ExitPlanMode`.